**Q: I deploy Claude Code through managed settings and one of my `sandbox.credentials` mask entries has an `extract` regex with no parentheses. Is that secret now wide open?**

No. Claude Code tries to keep the credential protected. If a managed entry in `files` or `envVars` fails validation but its `path` or `name` is valid and its `mode` is `mask` or `deny`, Claude Code treats it as `deny` until you correct it. An `extract` pattern lacking a capturing group is one such failure.

A degraded `files` entry has two side effects. It locks `filesystem.disabled`, the setting that switches off filesystem isolation, exactly as an explicit `deny` entry would. And if the managed settings themselves turn filesystem isolation off, the degraded entry is not enforced.